Junie, the JetBrains coding agent, follows a four-step workflow that balances agent autonomy with developer control:

1. Task assignment: developers delegate coding tasks ranging from simple changes to complex features.
2. Project exploration: Junie analyzes the codebase to understand project context.
3. Solution proposal: Junie presents a plan for developer review before making changes.
4. Task execution and testing: Junie implements, tests and adjusts the code if needed.